**Lucid connector: building diagrams from other inputs**

The Lucid connector in the Claude marketplace includes three tools that build a diagram from another kind of input:

- `lucid_create_diagram_from_mermaid`
- `lucid_create_diagram_from_specification`
- `lucid_convert_svg_to_diagram`

As the names show, the first starts from Mermaid, a text syntax for diagrams, the second from a specification, and the third from an SVG, a vector image format.